To see exactly what Python Claude chose to run, a developer reads the server tool use blocks in the Anthropic API response. What that code produced appears in code execution tool result blocks, while Claude's explanations and analysis come as text blocks. This mix of three block types is what a response looks like once Claude has used the code execution tool.